An escape room designer's C# tool asks Claude for puzzle chains as JSON. Counting thinking, the developer expects about 3,000 tokens of output per request and has capped the reply at 3,200, figuring that a small margin is plenty for Claude Opus 5.6.

That margin is too thin. With structured outputs (responses shaped to a JSON schema) or strict tool use (tools marked `strict: true`), a response on Claude Opus 5.6 can use more output tokens than it returns. The size of the visible JSON therefore understates what the request needs.

The cap is `max_tokens`, written `MaxTokens` in C# and Go and `maxTokens` in Java and PHP. Allow about twice the expected output, including thinking, which is always on for Claude Opus 5.6. For the puzzle tool, 3,000 expected tokens means setting `MaxTokens` to roughly 6,000.